**Still in beta on the cloud platforms?**

*My notes say schema-constrained responses from Claude are experimental, at least outside Anthropic's own API. We deploy through more than one cloud. What's the status?*

Those notes don't match the current status. Structured outputs, which make Claude's response follow a JSON schema sent with the request, are a stable feature. The status is stable on each of these platforms:

- Claude API
- Amazon Bedrock
- Amazon Bedrock (bedrock-runtime)
- Claude Platform on AWS
- Claude Models on Google Cloud (Anthropic managed)
- Claude Models on Google Cloud (Google managed)
- Microsoft Foundry

None of the seven is marked beta. You still need a model that supports structured outputs, such as `claude-opus-5-6`.